# Migration note: moving structured outputs code to the Claude Java SDK

A team porting a Claude structured outputs integration from another SDK to Java should revisit three assumptions.

**Assumption 1: the SDK will tidy up my constraints.** With most SDK helpers, a field limited by `minimum: 100` is simplified before Claude receives it: the sent schema holds a plain integer, and `{minimum: 100}` is added to the field's description. If that helper validates responses, it then checks the answer in your code against the original schema with all its constraints, including the removed ones; the check exists only in helpers that validate. Java has no transformation step. Its local schema validation rejects an unsupported constraint outright.

**Assumption 2: any class can describe the output.** The Java SDK turns JSON responses into objects with Jackson Databind (`com.fasterxml.jackson.databind`), and Jackson cannot instantiate a non-static inner class. Make each schema class top-level, or mark a nested one `static`.

**Assumption 3: a list type is enough.** Java keeps generic type information for fields in class metadata, but erases it in other scopes. Wrap the list in a class:

```java
static class Book {
    public String title;
}

static class BookList {
    public List<Book> books;
}
```

A JSON schema can be derived from `BookList.books`, because it is a field and its `List<Book>` type survives. A local variable declared as `List<Book>` does not yield a valid schema, even though the type is written the same way. Both classes above are `static` nested classes, which also satisfies Jackson.